**No `prefix_mismatch_behavior`, no append-only history: two duties**

`prefix_mismatch_behavior` is the beta Claude API setting (header `thinking-binding-controls-2026-08-01`) that decides what happens when a resent thinking block fails the prefix check because content before it changed. An integration that omits it, and that also edits `system`, `tools`, or earlier messages, has two jobs on models with preserved thinking. It must catch the 400 error, and it must watch for failing thinking that reached Claude without any error, which can occur on Claude Opus 5.5, for instance. You can check which case a request gets, yet both paths still belong in the code.